**Q: What's "Part 0" in the employment-legal cold-start interview?**

Part 0 is the short preliminary stage of the cold-start-interview skill in the employment-legal plugin, which lives in Anthropic's claude-for-legal repository. Its title is "Who's using this, and what's connected", and it consists of three quick questions that Claude asks before getting into employment specifics. They cover who will use the plugin day to day, the setting the user practices in, and which integrations are connected.

The skill describes their role in one line: "These shape how the plugin works, not what it can do." A non-lawyer's answer, for example, changes how outputs are framed, but every feature stays available.